**Different 400 messages, one broken conversation history**

Two developers on a payments team compare notes. One of them had a Claude Code session stop with a complaint about concurrency, and the other saw a message about a duplicate ID. They assume they hit separate bugs, but Claude Code treats all of these messages as the same condition:

```text
API Error: 400 due to tool use concurrency issues. Run /rewind to recover the conversation.
API Error: 400 orphaned tool_result in conversation history. Run /rewind to recover the conversation.
API Error: 400 duplicate tool_use ID in conversation history. Run /rewind to recover the conversation.
API Error: 400 ... unexpected `tool_use_id` found in `tool_result` blocks
API Error: 400 ... thinking blocks ... cannot be modified
```

In each case the conversation history reached the Claude API in an inconsistent state. The order of `tool_use`, `tool_result` and `thinking` blocks in that history no longer matches what the API expects. Both developers recover by running `/rewind`. If either uses Opus 4.7 or Opus 4.8, `claude update` comes first, because on versions before v2.1.156 `/rewind` doesn't clear the error.